A team that wants Claude to act as a teammate inside Slack gives it two kinds of access. One is access to Slack channels, which the team itself chooses. The other is a connection to the team's tools, its data and its codebases. Anthropic offers this arrangement under the name Claude Tag, which was in beta for Team and Enterprise customers as of June 23, 2026.